**Q: Our desktop is high resolution, so screenshots get shrunk a lot before Claude sees them. On the `computer_20251124` tool, does the model we pick change how well clicks land?**

Yes. Among the models that use `computer_20251124` (a beta version of the computer use tool, sent with the `computer-use-2025-11-24` header), click precision differs:

- **Claude Sonnet 4.6** clicks with more mechanical precision than Claude Opus 4.6, and it is more robust when screenshots need heavy downscaling.
- **Claude Opus 4.7** narrows that gap. Its precision is roughly comparable to Sonnet 4.6, and because its resolution limit is higher, the screenshots need less downscaling in the first place.

With heavy shrinking in play, Sonnet 4.6 and Opus 4.7 are both stronger on click precision than Opus 4.6.